**`ANTHROPIC_AUTH_TOKEN` is a carrier, not a credential type**

`ANTHROPIC_AUTH_TOKEN` hands a token to the Anthropic Terraform provider without changing what that token may manage on the Claude API. The token counts as whichever credential issued it, so one that came from a login follows the login rules and one that came from federation follows the federation rules. The provider block's `auth_token` argument is judged the same way. Tokens obtained through the federation environment variables are classed as federation profiles.